**Q: Our browser-based Zoom Video SDK client has WebRTC trouble for a few people, and separately it gets sluggish. Where would you look first for each?**

The Zoom plugin, a partner-built Claude plugin in anthropics/knowledge-work-plugins, addresses both in the web-specific table of its Video SDK troubleshooting reference. For issues with WebRTC, the browser technology for real-time audio and video, the possible cause is browser incompatibility, and the solution is to check browser support. For performance issues, the possible cause is too many video streams. The reference offers two ways to ease that: reduce the number of participants or reduce the resolution. It states both diagnoses as possible causes.